Halfway through a research chat in claude.ai, an agency strategist named Priya saw a QuickDesign brand search fail after several had worked. The error read `401 invalid_token`, and she wondered whether she needed to set the connection up again.

The QuickDesign skill's troubleshooting guide gives a smaller fix: retry the same prompt. QuickDesign's connector is a remote MCP server at `https://app.quickdesign.io/api/mcp`, and claude.ai holds a token for it that it obtained through OAuth when Priya clicked Allow. According to the guide, a `401 invalid_token` in the middle of a chat likely means that refresh-token rotation, the swapping of an old refresh token for a new one, hit a race. The guide says claude.ai will auto-refresh on the next call. Priya therefore sends her request again unchanged, and that call triggers the refresh.